A small helper in an amateur football league's match-report generator uses plain `net/http` plus a home-made retry loop. It was written because one endpoint had no method on the Claude client, and the author assumed the library could not reach it.

The Anthropic Go SDK is typed around the documented Claude API, yet it remains usable for undocumented endpoints, parameters and response properties. For endpoints, the client has HTTP verb methods such as `client.Get` and `client.Post`. They respect the `RequestOptions` configured on the client, retries included, so the hand-written loop can be deleted.

```go
var params map[string]any
var result *http.Response
err := client.Post(context.Background(), "/unspecified", params, &result)
```

`client` is the value from `anthropic.NewClient()`, and `"/unspecified"` stands in for the real path.